**Microsoft Graph permissions requested for personal accounts**

The Microsoft Graph permission set that Claude's Microsoft 365 connector requests for a personal Microsoft account (connected on a Free, Pro, Max, or Ultra plan) has twelve entries: `User.Read`, `offline_access`, `Mail.Read`, `Mail.ReadWrite`, `Mail.Send`, `MailboxSettings.Read`, `MailboxSettings.ReadWrite`, `Calendars.Read`, `Calendars.ReadWrite`, `Files.Read.All`, `Files.ReadWrite.All`, and `People.Read`. Each person consents for their own account, with no admin step involved. Outlook.com, Hotmail, Live, and MSN accounts are examples of personal accounts.